**`createEnrollmentURL` and `actionURLs.create` for user profiles**

`client.beta.userProfiles.createEnrollmentURL` sends POST /v1/user_profiles/{user_profile_id}/enrollment_url and returns a `BetaUserProfileEnrollmentURL`. `client.beta.userProfiles.actionURLs.create` sends POST /v1/user_profiles/{user_profile_id}/action_urls and returns a `BetaUserProfileActionURL`. Both are beta methods of the Anthropic TypeScript SDK, and both take the `userProfileID` first. The former is a method directly on `userProfiles`, while the latter belongs to the nested `actionURLs` resource. Below, `client` is the SDK client and `params` stands for request parameters.

```ts
client.beta.userProfiles.createEnrollmentURL(userProfileID, { ...params }); // -> BetaUserProfileEnrollmentURL
client.beta.userProfiles.actionURLs.create(userProfileID, { ...params });   // -> BetaUserProfileActionURL
```